**Q: Creating agents on demand instead of keeping them configured in advance: what are the upsides and the catches?**

The pattern is called dynamic agent generation, meaning agents are assembled at runtime and dissolved when their task ends. Anthropic's "Building Effective AI Agents" guide credits it with advantages in resource optimization and task-specific performance. Rather than maintaining pre-configured agents, a system can analyze each incoming request, automatically instantiate an agent with precisely the capabilities required, and free those resources when the task completes.

The guide also warns that significant challenges remain in three areas: context management complexity, emergent behavior risks, and the overhead costs of dynamic creation. Its advice is that organizations should approach the pattern as experimental territory.